**Size limits for web tool domain lists in Claude Managed Agents? Min and max, please.**

An `allowed_domains` or `blocked_domains` list on a `web_search` or `web_fetch` entry holds from 1 to 64 domains. Every domain is 1 to 255 characters long, and none may appear twice in the same list.

The minimum of one matters: a list with zero entries is treated as ambiguous and refused with a 400 `invalid_request_error`. The message includes `allowed_domains: Empty list of domains is ambiguous. Provide at least one domain or null.` When you want the tool to have no per-tool restriction, leave the field out or send `null` as its value.